**`run` must not block the event loop (self-hosted worker, Anthropic TypeScript SDK)**

The `run` function of a custom tool has to be non-blocking when the tool is used with the Anthropic TypeScript SDK's beta self-hosted environment worker, `client.beta.environments.work.worker({ ... })`, which serves managed-agents sessions. A `run` that blocks the event loop can cost the worker its work item. Examples of blocking code are a CPU-bound loop, `fs.readFileSync` and `execSync`. Await async APIs instead, or move CPU-heavy work to a worker thread or child process.